The default model on the Claude Max plan changed with an Anthropic changelog announcement, and the model that became the new default was Claude Opus 5. For subscribers on the Claude Pro plan, the same announcement gave the model another role, naming Claude Opus 5 as the strongest model that Pro offered at the time of the announcement.